**CLI command for 20 concurrent calls over 30 seconds?**

I need to hit my MCP server's `search` tool with 20 parallel calls for half a minute using the MCP Inspector CLI. What's the command?

```bash
mcp-inspector --cli <server> --method tools/call --tool-name search \
  --tool-arg query=mcp --load --load-concurrency 20 --load-duration 30
```

Replace `<server>` with your server. `--tool-name` and `--tool-arg` pick the tool and its argument, and `--load` turns a single call into a load test. `--load-concurrency 20` allows up to 20 calls in flight at once. `--load-duration 30` stops new calls from starting after 30 seconds, though calls already in flight still finish. The CLI connects, runs the test and disconnects.